An employee who needs a password reset, an MFA reset, or access to something can have the request handled in chat, with no human in the queue, according to one provider's listing on Claude Marketplace. That provider is Serval, an AI-native service management platform powered by Claude, which frames the feature as resolving requests in the place where employees already work.